Claude Code's model variables for Microsoft Foundry hold deployment names that you chose yourself, so keep a record of them as you create them. There is one deployment each for Claude Opus, Claude Sonnet and Claude Haiku, created after you make a new resource whose name you should also note. Both the resource and its Claude deployments are created in the Microsoft Foundry portal, found at https://ai.azure.com/.